Two permissions matter before an administrator begins preparing Azure for Claude Desktop on 3P (third-party) with Microsoft Foundry. Permission to create resources is always required. Permission to register an application in Microsoft Entra ID is required when the organization uses in-app sign-in, the approach where users sign in with their Entra ID account inside the app. With these permissions in place, the administrator goes through the Azure setup steps a single time for each Azure subscription.